**Logs show our executor usually starts asking the advisor at turn 4 without being told. What value should `NUDGE_TURN` get?**

Something greater than 4, such as 5. In Anthropic's example loop for the advisor tool (beta, header `advisor-tool-2026-03-01`), `NUDGE_TURN` is the assistant turn before which your code sends a reminder if the executor model hasn't yet consulted the advisor model. Its default is 2.

You've already done the required first step, which is measuring when the first advisor call happens with no nudge in place. The rule from there is simple: if the executor calls reliably, typically starting at turn N, set `NUDGE_TURN` above N. A lower value risks prompting a call before the executor has gathered context, and that early call can displace the better-timed one it would have made unprompted.